**Which events track a workflow run in Claude Managed Agents, and where does the final outcome appear?**

Seven event types make up the `workflow_run.*` namespace:

- `workflow_run.created`: a run was created.
- `workflow_run.status_running` and `workflow_run.status_idle`: the run is running or idle.
- `workflow_run.status_ended`: the run ended, and this event carries `result`.
- `workflow_run.phase_started` and `workflow_run.phase_ended`: one of the run's phases started or ended.
- `workflow_run.error`: the server reports an error.

Read the outcome from `result` on `workflow_run.status_ended`. The error event has two meanings to handle: it can report an error of a run, or it can report a start that the server refused. Seeing `workflow_run.error` therefore does not prove that a run got going.